To tell the setup component that a new tunnel token is wanted, you raise a number. This applies to programmatic-access Docker Compose deployments of Claude Platform MCP tunnels, a research preview feature. Leave the number where it was and the setup binary will refuse the rotation. The integer in question is the value of the `setup` service's `--token-version` argument, so a deployment currently at `--token-version=1` moves to `--token-version=2`.